**Q: Will bumping `budget_tokens` also wipe my cached system prompt and tools, or just the conversation?**

A: The conversation always; the rest depends on the Claude model. On the Claude API, the thinking configuration, meaning the thinking mode plus `budget_tokens` when you use extended mode, is rendered into the prompt itself. Changing either value therefore invalidates the messages cache on every model. Whether the tools and system caches go as well is a matter of placement: they are invalidated only on models that render the thinking configuration ahead of them, and they stay valid on the others. To avoid the question entirely, hold the mode and budget constant across the requests that should share a cache.